Reading a model on a small laptop screen, a private equity associate keeps losing track of where reported years stop and forecast years begin, and subtotals blend into the final figures.

The visual separation guidelines in the 3-statement-model skill of Anthropic's anthropics/financial-services repository assign a different border to each kind of boundary. A thin vertical border runs between historical columns and projected columns. A thick bottom border follows section totals, with Total Assets given as the example. Subtotals get a single bottom border, and grand totals get a double bottom border.

The associate therefore draws one thin vertical line to the right of the last historical year, then works down the rows, choosing single, thick or double bottom borders according to whether each row is a subtotal, a section total or a grand total.